**Q: I sent Claude a request with a pile of images and documents and got a media error back. How do I tell which attachment caused it?**

Check the `paths` array in the error details. The Claude Messages API defines `MediaDownloadFailedErrorDetails`, with `error_code: "media_download_failed"`, and `MediaProcessingFailedErrorDetails`, with `error_code: "media_processing_failed"`. Both carry `paths`, an array of strings giving the position of every image or document block that failed with that code. Entries follow the order in which you sent the blocks, and nested blocks are included.

```json
{
  "error_code": "media_download_failed",
  "paths": ["messages.0.content.1"]
}
```

A path such as `messages.0.content.1` points to a block in a message's content. A longer one such as `messages.0.content.1.content.0` points to a block inside a `tool_result` block.